An independent marketing consultant pays for Claude Pro and wants to ask plain questions about campaign numbers and get charts back. She assumes that this kind of tool is reserved for large company accounts, so she keeps assembling charts by hand in a spreadsheet.

Her plan already qualifies. Claude Data, which turns questions about connected data into dashboards and other formats, is available on Pro, Max, Ultra, Team, and Enterprise plans. Two of its features are in beta. Certified queries are the official queries that a data team has approved. Live sharing lets people in an organization see dashboard results that come from the sharer's own data connections. To begin, she connects the warehouse or app that holds her numbers and asks Claude for a dashboard in a chat.